Flag file activation is a pattern that the plugin-dev hook-development skill describes for a temporarily active Claude Code hook. The hook script names a flag file in the project root, `$CLAUDE_PROJECT_DIR`. When that file is absent, the script runs `exit 0` and skips validation. When it is present, the script reads the hook input with `input=$(cat)` and runs its validation logic.

```bash
#!/bin/bash
# Only active when flag file exists
FLAG_FILE="$CLAUDE_PROJECT_DIR/.enable-strict-validation"

if [ ! -f "$FLAG_FILE" ]; then
  # Flag not present, skip validation
  exit 0
fi

# Flag present, run validation
input=$(cat)
# ... validation logic ...
```